Building a saved request in her API client, Hana, a platform administrator at a university lab, reaches the headers tab and stops. Her aim is to change which encryption key the lab's Google Cloud project uses in the US for Claude on Google Cloud's Agent Platform, and she is unsure which API version and content type to enter.

The request belongs to the Claude API's beta Update Google-Managed Project Data Controls endpoint, `POST /v1/organizations/providers/google/projects/{project_number}/data_controls`. Anthropic's example call to it sends these two headers:

```
anthropic-version: 2026-10-21
Content-Type: application/json
```

The `anthropic-version` header is optional on this endpoint, and `2026-10-21` is the value the example uses. `Content-Type: application/json` matches the body, which is JSON holding `cmek` (the customer-managed encryption key control), `storage` (the customer-owned storage control), or both. Hana also adds `anthropic-beta: google-managed-data-controls-2026-09-01` and her `Authorization` header.